**Is there a cap on how many people can log in through the Claude apps gateway? Is it per user?**

There is a cap, but it is counted per client IP address rather than per user. By default, each address is allowed the following every 10 minutes:

- 30 sign-in starts, controlled by `rate_limits.device_authorization`
- 10 sign-in code submissions, controlled by `rate_limits.device_verify`

Both settings live in `gateway.yaml`, the Claude apps gateway's config file. The defaults are meant for a small team. Everyone who appears to the gateway from one address draws on that address's allowance, so a rollout to thousands of developers can reach the limits on its first morning.